**How do readers verify the scores on a custom hillclimb page?**

*My teammate looked at the results page I built for our Claude API eval hillclimb (an extra page next to `report.html`) and asked where a 0.6 came from. I had no quick answer. What's expected here?*

Every number on the page should lead to its evidence through a link. At the cell level, link each cell to its trace file wherever one exists, so your teammate can click from the score to the run behind it. At the round level, show the first line of that round's `change.md`, the file describing what was changed, together with the round's diff. A reader can then see both what was altered and what the altered version did.